**Reading installation values, unknown strings and null**

A Plugin object from the Plugins API (Claude Enterprise only, and not for Claude Console or HIPAA-readiness organizations) may report `auto_install`, `available`, `not_available` or `required` as its organization-wide installation setting. Code that parses it should also expect a string outside that list, since values the API has not yet named come back exactly as stored. A null means the Plugin is member-owned and uses shares in place of this setting. The field carrying these values is `organization_installation_preference`.